Whether a Gmail message counts as accounting mail is decided by keyword matching in the Accounting Email Listener, the Python script from the email-agent demo of the anthropics/claude-agent-sdk-demos repository. Built-in terms include audit, purchase order, reimbursement, financial statement, payroll, tax, budget, expense, bill, payment, receipt and invoice. To catch emails that use a different term, open `accounting_email_listener.py` and add an entry such as `'your_custom_keyword_here'` to the list named `ACCOUNTING_KEYWORDS`.